**`type` or `form_input` for filling a field**

`type` enters its `text` input as a literal string wherever the focus currently is:

```json
{ "text": "winter boots" }
```

`form_input` instead points at a form element by reference and sets its `value` directly. That `value` may be a `string`, `number` or `boolean`. A checkbox takes a `boolean`, and a select takes either an option's value or its visible text. Both members belong to `browser_toolset_20260801`, the Claude API's browser use tool, and your application executes them in its own browser.